**Linked Billing Compared: What Belongs to the Product and What Belongs to the Customer**

On November 17, 2026, Anthropic made linked billing available in beta. With it, a product built on the Claude API can send a customer's usage charges to the customer's Claude Platform organization, and no API key has to be pasted. It requires that both organizations pay Anthropic directly and that the customer's admin approves. The feature separates where a request runs from who pays for it, and the table shows how the two sides divide.

| Question | Product's organization | Customer's organization |
|---|---|---|
| Where do linked requests run? | They run here. | They do not run here. |
| Whose settings govern them? | Its rate limits, data retention, and encryption keys apply. | Its own arrangements, like IP allowlists and zero data retention, don't apply. |
| Who is charged for a customer-paid request? | It is not billed. | It is billed, though some promotional credits can't pay for these requests. |

The operating conditions of a linked request therefore come from the product's side. The spending controls sit on the customer's side. A customer can set a monthly spend limit separately for each product and can unlink whenever it chooses. Two qualifications attach to that limit. It isn't exact, and Anthropic measures progress toward it using list prices.